If a teacher plan is running over its page cap, Anthropic's `k12-lesson-differentiation` skill has Claude trim other material and keep the plan's two rationale sections. Those sections, titled `Why this works (1)` and `Why this works (2)`, each pair one particular choice in the design of the tiers with the reason behind it. A broad claim like "scaffolds help learners" does not satisfy the requirement. In the skill, which is part of the k12-teacher-skills repository, this test is check O4, rationale notes.